**Code review: a non-interactive Claude Code run on Agent Platform that never goes fast**

The author wanted Fable 5.2 in fast mode, Claude Code's lower-latency and higher-cost configuration, on Google Cloud's Agent Platform. The change saved `"fastMode": true` in the project settings and added this command, run in a region outside the supported set:

```bash
claude -p "Summarize this project" --model claude-fable-5-2
```

**Comment 1: the saved setting is inert here.** On Agent Platform, `"fastMode": true` has no effect in user, project, local, or managed settings. Claude Models on Google Cloud (Anthropic managed) ignores it in the same four places. In non-interactive mode, fast mode has to arrive through `--settings`, alongside Opus 5.6 or Fable 5.2 as `--model`.

**Comment 2: the region rules fast mode out.** Agent Platform supports it only in the global region or the US or EU multi-region. Elsewhere a non-interactive session runs at standard speed, and an interactive `/fast` would show a message containing `Fast mode needs Vertex region`. The region is set in the shell before Claude Code starts.

**Suggested version:**

```bash
export VERTEX_REGION_CLAUDE_FABLE_5_2=global
claude -p "Summarize this project" --model claude-fable-5-2 --settings '{"fastMode": true}'
```

**Comment 3: if the model changes.** Opus 5.6 uses a different variable, as in `export VERTEX_REGION_CLAUDE_5_6_OPUS=global`, and needs Claude Code v2.1.354 or later. Fable 5.2 needs v2.1.322 or later.

**Comment 4: cost.** Standard speed suits batch processing and CI/CD pipelines better, so confirm that latency matters for this run.